From the first candidate search to the end of onboarding, a hiring process can be handled in Claude: finding candidates, advancing them along the pipeline, scheduling interviews, submitting feedback, triggering offers and running onboarding end to end. The Claude marketplace listing assigns these capabilities to recruiters and HR teams who use Darwinbox's MCP server, the link between Claude and the Darwinbox HR platform.